A QA tool asks Claude to generate whole test suites and pass them to a custom save function. The response is streamed, yet the progress panel sits blank for minutes and then fills at once. The developer suspects a dropped connection and has started adding retries.

The pause comes from a Claude API default. Each tool-input parameter is buffered and validated before any `input_json_delta` event, the stream event that carries tool-input fragments, is sent for it. A file body, code block or document therefore stays invisible until it is fully generated.

Adding one field to the save tool's definition turns the buffering off for that tool:

```json
"eager_input_streaming": true
```

Fragments then stream as they are generated. The cost is the validation guarantee, so the field should stay off when the client cannot handle invalid JSON. On Claude Opus 5.6 and Claude Sonnet 5.6, a tool with `strict: true` can still deliver its input at the end.